**`sandbox.credentials` deny entries in Claude Code**

`sandbox.credentials` holds `files` and `envVars` entries. With `"mode": "deny"`, the Bash sandbox blocks reads of the paths in `files`, and Claude Code removes the variables in `envVars` from the environment it starts sandboxed commands with. Denying `~/.ssh` can make git over SSH fail in sandboxed commands.

```json
{
  "sandbox": {
    "credentials": {
      "files": [
        { "path": "~/.aws/credentials", "mode": "deny" },
        { "path": "~/.ssh", "mode": "deny" }
      ],
      "envVars": [{ "name": "GITHUB_TOKEN", "mode": "deny" }]
    }
  }
}
```